**Can I just turn on MCP tunnels? And will my Enterprise tunnel use the same token?**

*Our team builds on Claude Platform, but another department has Claude Enterprise. Is this generally available, and can we share auth setup?*

MCP tunnels on Claude Platform are a research preview feature, so you have to ask for access first, through the form at https://claude.com/form/mcp-tunnels.

Don't plan on sharing the auth setup with the other department. The access token and request headers that you use for the Tunnels API on Claude Platform apply to Claude Platform only. A tunnel created in Claude Enterprise comes with tunnel credentials of its own, so treat the two as separate setups.